A failed attempt to link a service during onboarding can have a cause on the organization's side or on the user's side. At the organization level, an Owner may not have enabled the connector, or company policy may block third-party integrations. For the individual, the account with that service may not be active, or the authentication flow may have been left unfinished. An administrator or the IT department is the next contact when none of these resolves it. This applies to recommended connectors in Claude enterprise search on Team and Enterprise plans.